An ARN identifies the signing key if you use `aws_kms`, and the resource name of a single key version identifies it if you use `gcp_kms`. Those are the two key management services in which a self-hosted Claude Managed Agents server can keep the key for agent tokens, instead of a file (`key_file`) or a secret (`key_secret`). The identifier goes in `agent_identity.kms_key.key` (`CMA_AGENT_IDENTITY__KMS_KEY__KEY`), which becomes mandatory once the service is named in `agent_identity.kms_key.provider` (`CMA_AGENT_IDENTITY__KMS_KEY__PROVIDER`).